Marta administers her company's organization and has been copying a role's allowed actions into a spreadsheet by hand. The sheet goes stale quickly, and she wants a script that asks for the current list instead.

The Claude API has an endpoint for this, List Compliance Role Permissions. It returns the permissions held by one role inside one organization, so a single request answers the question "what may this role do?" The method is GET and the path is:

```
GET /v1/compliance/organizations/{org_uuid}/roles/{role_id}/permissions
```

Marta replaces `{org_uuid}` with her organization's UUID and `{role_id}` with the role's ID, then sends the request to `https://api.anthropic.com`. Each call covers only the role named in the path, so her script makes a separate call for every role that she tracks.